A data analyst maintains a survey-summarizing notebook that uses an Anthropic SDK. He exports a fresh, valid token in his shell, yet the Claude API keeps answering 401. A forgotten line in his shell profile still sets an old key from a previous project.

When both `ANTHROPIC_API_KEY` and `ANTHROPIC_AUTH_TOKEN` are set, the API key wins over the token. Some older major versions of the SDKs send both headers. A stale key therefore produces a 401 `authentication_error` even though the token is valid.

The fix is to unset whichever variable isn't meant to be used. Since the analyst wants the token, he removes the key:

```bash
unset ANTHROPIC_API_KEY
```

Someone who intends to use the API key would unset `ANTHROPIC_AUTH_TOKEN` instead, and would need that key to be valid.